**When the Claude desktop app on Linux doesn't cover your need**

The Linux beta of the Claude desktop app has gaps, including its restriction to Debian-based distributions. When your distribution or the thing you want isn't yet covered there, Anthropic offers a tool built on the very Claude Code engine that the desktop app uses, with support for more Linux distributions. That tool is the Claude Code CLI, and its system requirements are the place to confirm that your distribution qualifies.